**Q: In our `tools` array we've always put `cache_control` on the tool entry itself. Does that habit carry over to tools defined in a system message?**

Mostly. Under the Claude API beta `inline-tools-2026-09-15`, a tool defined mid-conversation sits in a `tool_addition` block, with its full entry inside `definition`. The prompt caching marker `cache_control` may go inside that definition, as you are used to, or on the `tool_addition` block that wraps it. Choose one of the two spots for a given tool and do not mark both.

One exception overrides the habit: a definition that has `defer_loading: true` must never have `cache_control`. If you copy entries from existing tool configs into `definition`, check for that combination, and check that nothing else is adding a second marker on the block.